**Q: When Claude finishes something, what form does the result take? I need things I can keep editing and pass along to colleagues.**

Anthropic's Claude product overview names three kinds of output. The first is finished, editable work: polished files that are ready for your review. The second is Artifacts, which the overview defines as "Shareable, on-brand designs, slides, and documents." You can edit an Artifact yourself or tell Claude what to change. The third is interactive visuals, meaning charts, diagrams and similar visuals built right in the conversation. For passing work along to colleagues, Artifacts are the type described as shareable, and both Artifacts and the finished files can be edited after Claude delivers them.